An admin screen for a theater's script library should show each play's name, format, size, and upload date. The developer wonders how much of that must be computed by hand after sending a script to Claude's Files API. The upload response is a file object that already carries those values:

```json
{
  "id": "file_011CNha8iCJcU1wXNR6q4V8w",
  "type": "file",
  "filename": "document.pdf",
  "mime_type": "application/pdf",
  "size_bytes": 1024000,
  "created_at": "2025-01-01T00:00:00Z",
  "downloadable": false,
  "expires_at": null
}
```

`filename`, `mime_type`, `size_bytes`, and `created_at` fill the four columns. `id` is the value passed as `file_id` in Messages requests, and `type` is `"file"`. `downloadable` is `false` for files the theater uploads itself, since only files created by skills or the code execution tool can be downloaded. `expires_at` can be `null`, so the screen's code must allow for an empty value.